"Model IDs and versioning" is the Claude Platform documentation page that explains how model IDs, aliases and pinned snapshots work. A model ID is the string that identifies a model on a platform, such as `claude-fable-5` for Claude Fable 5 on the Claude API. The page's address is https://platform.claude.com/docs/en/about-claude/models/model-ids-and-versions.